A technical writer is drafting internal docs for an app that embeds Zoom's chat assistant. The example code calls the product by two names, Zoom's documentation uses a third, and she needs to pick one.

The mismatch is recorded in the samples validation of the Zoom plugin's virtual-agent skill, in anthropics/knowledge-work-plugins. Class names in Zoom's Android and iOS sample repositories use "LiveSDK" and "Virtual Assistant", whereas the docs use "Virtual Agent". Because of this, the validation says: "Treat sample repos as implementation patterns, not canonical naming source."

For her draft, that means not taking the product name from sample classes; the docs' term is "Virtual Agent". The samples, zoom/virtual-assistant-android-sample and zoom/virtual-assistant-iOS-sample, remain the place to see how things are implemented.